To save an afternoon, the DevOps engineer at an aquarium's visitor-guide app considers editing the bucket parameter of the deployed CloudFormation stack and running an update. That stack set up the Amazon S3 bucket that the app's Claude Platform workspace uses as customer-owned storage for Enterprise Frontier Safeguards (EFS, in beta).

The update would cause damage. If the existing stack points at a new bucket, Anthropic loses access to the old bucket while it still holds the aquarium's data. New data can also keep going to the old bucket for a while after a move, so that access matters.

The engineer leaves the deployed stack untouched and creates the new bucket with a second, separate stack. A team on Terraform does the equivalent: the new bucket gets a folder of its own.